An unresponsive background session in Claude Code's research-preview agent view can be recovered by opening it. From v2.1.200, doing so led to a restart of the session's process, and the response that had been interrupted carried on from the point where it stopped. The component that performed the restart was the supervisor, which stops, starts and restarts background session processes.